**Timeline: a regulator's subpoena through the `/matter-update` skill**

This hypothetical sequence follows one matter through `/matter-update`, the skill in Anthropic's litigation-legal plugin that logs developments in a matter's `history.md` and its row in `_log.yaml`.

**Week 1.** A regulator serves a subpoena. Counsel does not log it yet.

**Week 2.** Counsel runs the skill and overrides the default date of today with the date the subpoena arrived. The event is a regulatory development, so the skill's prompt on the `materiality` field says that regulator action, such as a subpoena, CID or enforcement notice, usually triggers disclosure analysis, and it asks whether to change the current value. Because the update references a document, Claude is also to ask, without pushing, whether there is a path to link; that prompt is optional. In `~/.claude/plugins/config/claude-for-legal/litigation-legal/matters/_log.yaml`, any field changes are applied, and `last_updated` takes the event date because counsel overrode the date.

**Week 3.** Counsel re-assesses the matter and raises its likelihood rating. The skill's prompt for a change in severity or likelihood reads: "Risk moved. Materiality should track. Current: `[current]`. Reclassify?" No date override is given this time, so `last_updated` is set to today. According to the skill, the log tracks when the record was last touched.

**Week 4.** Counsel notices a mistake in the summary written in Week 2. The skill does not edit past history entries, so the Week 2 text stays as written. Counsel logs a new entry that refers to the earlier one and states the correction.